Claude Mythos 5.2 (`claude-mythos-5-2`) and Claude Fable 5.2 (`claude-fable-5-2`) appear as supported advisors for every executor in the beta advisor tool's compatibility list, from Claude Haiku 4.5 to the two 5.2 models themselves. The executor is the model doing the task, and the advisor is the model it consults for strategic guidance. No other model holds this position, since Fable 5.2 and Mythos 5.2 executors accept only these two.